Plan mode is a read-only mode in Claude Code. While it is active, Claude explores, explains and proposes, but it will not edit files or run commands. It is meant for reviewing an approach before you let Claude execute it. You can toggle it with Shift+Tab (shortcuts vary slightly by terminal and IDE) or enter it directly with the `/plan` command, which optionally takes a task description.